**How much detail belongs in a Claude skill? My instinct is to leave whatever Claude generated alone in case I break something.**

You are free to edit it. A skill is a set of written instructions that Claude opens when a job calls for it, and every line is something you could have typed yourself. That means you can read it, question it and trim it like any other document. To decide what stays, imagine handing the job to a colleague and keep only what that person would need to do it. If you doubt a line, ask Claude whether it is really necessary, and cut it if the job doesn't depend on it.